**Lawtern plugin for Claude: how many skills, and what are they called?**

Eight. The Lawtern plugin, which works with Polish and EU law, includes these skills under Polish names:

- asystent, the entry point for general or multi-field requests
- orzecznictwo, for case-law research
- podmioty, for verifying counterparties, clients and companies in registers
- pytanie-prawne, for answering legal questions
- redakcja, for editing Polish legal texts
- spory, for litigation and proceedings before authorities
- terminy, for legal calculations such as deadlines and interest
- umowy, for contracts and related documents

Alongside the eight skills, the plugin includes the Lawtern connector, which connects to mcp.lawtern.com. According to the Lawtern listing, its answers are informational and are not legal advice.